# Troubleshooting: A Managed Agent Reads Sites You Did Not Intend

**Symptom.** An agent built with Claude Managed Agents answers product questions using third-party forums, although the team wants it to read only the vendor's documentation site.

**Look at what happened.** Open the session in the Claude Console. The session viewer, redesigned on August 19, 2026, groups the transcript by model request and adds a timeline minimap. Its Inspector panel shows per-tool statistics and raw events, which are the most relevant views here, along with session details and cost, mounted resources, and per-thread activity.

**Restrict the tools.** Since August 19, 2026, the `web_search` and `web_fetch` entries in the `configs` array of `agent_toolset_20260401` have accepted `allowed_domains` or `blocked_domains`. The setting goes on an individual tool's entry, so an agent using both tools needs both entries:

```json
[
  { "name": "web_search", "allowed_domains": ["docs.example.com"] },
  { "name": "web_fetch", "allowed_domains": ["docs.example.com"] }
]
```

Use `blocked_domains` when the aim is to exclude a few named sites.

**Common follow-up questions.**

- *Is `type` required?* No. An entry is identified by `name`, and `type` is optional.
- *Do older agent definitions need rewriting?* Requests that passed only `name`, `enabled`, and `permission_policy` continued to work after the update.
- *Where do the other new options go?* `max_content_tokens` is accepted by `web_fetch`, and `user_location` by `web_search`.
- *Why does the SDK code look different?* In the typed SDKs, the update turned `configs` entries into per-tool types, so review code that builds these entries.